**Q: Our harness trims tool output a little on every turn to keep the Claude API context tidy, and prompt caching keeps missing. How should we prune?**

Prune at natural boundaries, such as the end of a work phase, by collapsing bulky tool results to one-line extracts. Between prunes, keep the message array byte-identical. Each prune then causes one cold cache miss, whereas trimming every turn creates a new miss every turn.

This applies only to models that do not run the preserved-thinking check, which compares the conversation as sent. On models that run it, the same prune invalidates every later thinking block. Confirm your model's status on Anthropic's Preserved thinking page first.